**`ResultMessage` in a streaming UI**

`ResultMessage` is the Claude Agent SDK message that carries the final result, and a streaming UI uses it to detect that the agent has finished all its work. In Python, import it from `claude_agent_sdk` and test for it next to the `StreamEvent` branch of the `query()` loop. TypeScript uses `message.type === "result"` for the same check.

```python
from claude_agent_sdk import query, ClaudeAgentOptions, ResultMessage
from claude_agent_sdk.types import StreamEvent
import asyncio


async def streaming_ui():
    options = ClaudeAgentOptions(include_partial_messages=True)
    async for message in query(
        prompt="Find all TODO comments in the codebase", options=options
    ):
        if isinstance(message, StreamEvent):
            print(message.event.get("type"))
        elif isinstance(message, ResultMessage):
            print("\n\n--- Complete ---")


asyncio.run(streaming_ui())
```